**A colleague told me the QuickDesign command-line tool is MIT-licensed. Can you confirm?**

Your colleague has it right. `@quickdesign/cli`, the command-line interface for QuickDesign, is released under the MIT license, as its README states. This is the npm package that installs the `quickdesign` binary for generating AI images and videos, creating ads from a product URL, querying the Spy Brands competitor ad library and extracting Brand DNA from a website. The package also bundles a Claude Code skill, and its development repository is `ottasilver/quickdesign-cli` on GitHub.